**How do I get an implied control premium from EBITDA multiples?**

Apply both multiples to the same EBITDA, then compare the results. That is the method in the valuation-methodologies reference of the initiating-coverage skill (equity-research plugin, Anthropic's anthropics/financial-services repository). Multiply the target's last-twelve-months (LTM) EBITDA by the precedent transactions EV/EBITDA multiple and, separately, by the trading comps multiple, giving two enterprise values (EV). Divide the precedent EV by the trading EV and subtract 1. The illustrative example:

```
Target Company LTM EBITDA = $450M
Selected EV/EBITDA Multiple = 13.0x (precedent)
vs Trading Comps Multiple = 11.0x

Implied EV (Precedent) = $450M × 13.0x = $5,850M
Implied EV (Trading) = $450M × 11.0x = $4,950M

Implied Control Premium = $5,850M / $4,950M - 1 = 18%
```

Here the deal-based value sits 18% above the public-market value.